Consider a tool that lists Claude Enterprise members' requests for a higher spend limit and then denies some of them. The listing step is a `GET` and the denial is a `POST`, so the tool's Enterprise Admin API key needs a permission for each method. In the Spend Limits API, `write:spend_limits` covers `POST` and `DELETE` calls such as denials, approvals and override changes, while `read:spend_limits` covers the `GET` calls.